A woodworker who codes on the side is writing a Mac app that turns a furniture sketch description into a cut list with Claude. He wants a missing key, a busy service and a dropped connection to lead to different screens, and he is unsure how many error branches to write.

His app uses Claude for Foundation Models, the beta Swift package that makes Claude available through Apple's Foundation Models framework on iOS, macOS, visionOS and watchOS 27 (all in beta). The recommended pattern has three clauses:

```swift
do {
  let response = try await session.respond(to: prompt)
  print(response.content)
} catch ClaudeError.missingCredential {
  // Ask for a Developer API key.
} catch let error as LanguageModelError {
  // Rate limits, timeouts, guardrails, .contextSizeExceeded, decoding.
} catch {
  // Other ClaudeError cases, other API errors, transport errors.
}
```

The first clause catches the missing-credential case, the second handles errors shaped by Apple's framework, and the last takes whatever remains.